**A client ID that the app never sees**

Olu administers devices for a regional bank. To keep his profile for Claude Desktop on third-party (3P) tidy, he split the gateway sign-in settings into one entry per field, starting with `inferenceGatewayOidc.clientId`. The profile deployed, yet the app acts as if he had set nothing.

Claude Desktop on 3P never reads separate keys with dotted names. `inferenceGatewayOidc` is a single key, and its value is a whole JSON document containing all of its fields. Other array- and object-typed keys, such as `inferenceModels`, `managedMcpServers`, `allowedEgressHosts`, and `otlpHeaders`, work the same way.

Olu should delete the dotted entries and create one key named `inferenceGatewayOidc`. Its value is a JSON object with the fields listed in that key's entry in the configuration reference. Written as a JSON string, it works on every platform. He then fully quits and reopens the app.